**Detecting a self-hosted worker that grabbed a job and then hung**

*Experienced with job queues, new to Claude Managed Agents. What's the metric for "claimed but never acked"?*

That is `pending` (`Pending` in C# and Go), one of the fields that `GET /v1/environments/{environment_id}/work/stats` returns for a self-hosted Managed Agents environment (beta). It counts items a worker has claimed but not yet acknowledged.

Expect it to sit near zero when things are healthy. The worker helpers acknowledge each item before they process it, so an item that is being worked on doesn't count as pending. A worker that stalls between the claim and the acknowledgement leaves the number raised. Set the alert on a sustained non-zero value, since normal operation keeps the count near zero and doesn't guarantee exactly zero.